`session.status_idle` is the event that ends a refused turn in the stream of a Claude Managed Agents session (beta), and the session then goes idle. A turn counts as refused if either `stop_reason.type` or `stop_details.type` on that event is `"refusal"`. Both fields need checking, because on a refused turn `stop_reason.type` can be `"end_turn"` and `stop_details` can be `null`.